The `actor` object names the principal that an Inference hooks request is attributed to. An AI security server, the verdict service of a Claude Enterprise organization, finds it in the prompt frame:

```json
"actor": {
  "type": "user",
  "id": "user_01AbCdEfGhIjKlMnOpQrStUv",
  "email_address": "alice@example.com",
  "groups": [{ "name": "Finance" }]
}
```

The tagged `id` stays the same across requests for one account. Any of `id`, `email_address`, and `groups` can be null, and `type` may take values other than `"user"` in the future.